**Our system is several million lines. I assume I can take the size index from the Code Modernization plugin's assessment and turn it into a timeline and budget for management?**

No. The README of the Code Modernization plugin for Claude Code says the size index produced by the `assess` step is a relative measure meant for ranking systems against each other, and "never a schedule or a cost". It should not be converted into months or money. For a system of your scale, the README also gives specific advice: on systems in the millions of lines, work one module or unit at a time instead of taking on the whole codebase in one pass.